**Q: My understanding is that a protocol coming out of Step 4 of Anthropic's clinical-trial-protocol skill is only a draft that still needs human sign-off. Is that right?**

Yes. The example DRAFT disclaimer in Step 4 (operations and statistics) of the clinical-trial-protocol skill, in the anthropics/life-sciences repository, calls the generated protocol preliminary. It names five things the protocol requires:

- biostatistician review and validation of sample size
- clinical expert review of all content
- IRB (Institutional Review Board) approval before implementation
- FDA Pre-Submission or IND/IDE feedback, where IND is Investigational New Drug and IDE is Investigational Device Exemption
- legal/compliance review

The disclaimer appears in the summary that the skill tells Claude to display when Step 4 is complete.